**Q: How do I get a /commit skill in Claude Code to run git without asking me every time?**

List the git commands as Bash patterns in the skill's `allowed-tools` frontmatter field, separated by spaces:

```yaml
---
name: commit
description: Stage and commit the current changes
disable-model-invocation: true
allowed-tools: Bash(git add *) Bash(git commit *) Bash(git status *)
---
```

Whenever you invoke `/commit`, Claude can run `git add`, `git commit` and `git status` commands without per-use approval. The `disable-model-invocation: true` line keeps Claude from invoking the skill on its own.

Two limits apply. In the main conversation, the grant clears when you send a message after the invoking turn ends, and in auto mode the classifier can still block a listed Bash command.